`interleaved-thinking-2025-05-14` is a beta header to remove when migrating to Claude Opus 5.6 from either Claude Opus 4.5 or Claude Opus 4.1. Further removals depend on the starting model. From Claude Opus 4.5, drop `effort-2025-11-24`. From Claude Opus 4.1, drop `token-efficient-tools-2025-02-19` and `output-128k-2025-02-19`. A request left with no beta feature should be sent through the SDK's standard Messages method.